**Can I list two advisors on one Managed Agents agent? And are there naming conflicts with my specialists to watch for?**

One advisor is the limit. In Claude Managed Agents (beta header `managed-agents-2026-04-01`), the roster, which is the `multiagent.agents` list, may hold at most one `{"type": "advisor", "model": ...}` entry naming the more capable model that your working model consults mid-turn. There is one naming conflict: the advisor entry takes the name `anthropic.advisor` in the roster, so a specialist agent can't be called that. The server enforces both rules when the agent is saved. The same name shows up as `agent_name` on the advisor's thread events in the session's event stream.